**Q: I'm new to Claude Managed Agents and writing a Python client. Could someone show me a reconnect helper that gives me both missed and live session events without repeats?**

This generator uses the Python SDK's beta sessions API. It opens the stream, lists the history, and tracks event IDs in a `seen` set:

```python
def connect_with_consolidation(client, session_id):
    stream = client.beta.sessions.events.stream(session_id=session_id)
    history = client.beta.sessions.events.list(
        session_id=session_id,
    )

    seen = set()
    for ev in history:
        if not ev.processed_at:
            continue
        seen.add(ev.id)
        yield ev
    for ev in stream:
        if ev.id not in seen:
            seen.add(ev.id)
            yield ev
```

History events that have a `processed_at` value are yielded first and recorded. Stream events pass through only when their ID is new, and those IDs get recorded too. Call the helper on each connect or reconnect, because the stream does not replay anything.